**Q: Rolling our Claude apps gateway back to an older version tonight. Can I just swap the image and leave `gateway.yaml` alone?**

Not safely. Before you roll back, remove any config key from `gateway.yaml` that a later release added, or the prior binary can fail to boot. Two keys need special care:

- **A policy's `code` key**: don't remove it. Change it back to `cli` instead.
- **An upstream's `groups` key**: an upstream is the model provider that the gateway forwards requests to. If you remove only `groups` from an upstream, that upstream is left open to every developer.

The database schema isn't the obstacle here, since an older Claude apps gateway binary ignores migrations it doesn't recognize.